**A session update rejected over credentials**

Partway through a job, you notice that a Claude Managed Agents (beta) session lacks a vault, the credential store that holds a secret it needs. Sending a session update to add that vault fails: the request is rejected, because setting vaults through an update is not yet supported. The choice of vaults has to be made when the session is created. The field that carries this choice, accepted on create and refused on update, is `vault_ids`.